A Connector Request Block, in Anthropic's beta organization API, is a record that blocks one directory connector for an organization. Every block is addressed by the `directory_connector_id` of the connector it applies to, and all block endpoints sit under one path:

```
/v1/organizations/connector_request_blocks
/v1/organizations/connector_request_blocks/{directory_connector_id}
```

The first form lists an organization's blocks. The second form, with a connector's ID filled in, is used to get, set or delete the block for that single connector.